**Q: I've always treated the Claude Code VS Code extension and the terminal version as two separate tools with separate histories. Do I have to pick one per task?**

No. The VS Code extension and the Claude Code CLI (the command-line interface you run in a terminal) share your conversation history and your Claude Code settings. You can begin a task in one and carry on in the other. For instance, to continue a chat panel conversation in the CLI, run this in the folder where you started it, then select the conversation:

```bash
claude --resume
```

They aren't identical, however. Some commands and the `!` shell shortcut are available only in the CLI. To use those from VS Code, run the CLI in VS Code's terminal.